**Which settings make a deny verdict stop a request?**

For a deny from your AI security server to block a request, **Enforce verdicts** must be on and **Mode** must be either **Block the request** or **Allow the request**. Claude Enterprise Inference hooks call that state Enforcing. Picking **Shadow mode** instead, with the switch still on, keeps verdicts arriving while denies have no blocking effect, which is the Shadow state. With the switch turned off, no inspection takes place and the server receives no contact at all, which is the Off state.